**Q: I'm listing review notices with the Claude platform's beta Compliance API, and one that I expected is missing. My guess is that my key can't read all the cases tied to it. Could that be the reason?**

It could. List Review Notices returns a notice only if the API key can read every case in that notice's `case_ids`. If even one of those review cases is unreadable to the key, the notice is left out.

```
GET /v1/compliance/review/notices
```

The endpoint lists Anthropic's notices to the organizations that the API key can reach, so the organization that received the notice must also be reachable with your key. By default, the newest notices appear first.